Looking at one session's activity and detecting overreach are separate needs for anyone operating Claude Managed Agents (beta). If the concern is an agent acting outside what it was granted, run a job of your own over every session's events; this is the optional offline review. If you simply want to see the actions an agent took in a given session, open the Claude Console session viewer.